**Test setup** fails for a bucket that holds Anthropic's investigation requests at a restaurant-reservation company. Permissions look fine. The only recent change is that an engineer applied the company's standard "delete after 90 days" rule to it.

That added rule explains the failure. The bucket is the Case bucket for Enterprise Frontier Safeguards (beta) on Claude Platform, where Anthropic writes Safety Cases, its requests to investigate a set of messages. Its Amazon S3 lifecycle rules aren't meant to be edited directly. A bucket that adds an expiry rule, or that lacks a required rule, fails **Test setup** or a later check, so a change made after a passing test can still be caught.

The supported adjustment is a longer life for Safety Cases, Safety Notices, and responses: set `ReviewExpiryDays` (CloudFormation) or `review_expiry_days` (Terraform) when deploying the setup file.